**On reconnect I use the Claude Managed Agents history purely to collect IDs and then throw it away. We recently added async tools. Anything to change?**

Yes: read the history for work you still owe. The standard reconnect for a Claude Managed Agents session (beta) opens a new stream, lists the full event history to seed a set of seen event IDs, and tails live events while skipping the ones already seen. When the session uses async tools, there is an additional duty. The history can contain tool calls that are still waiting for your application's answer, and you need to answer them. Deduplication only filters repeated events and doesn't reply to anything, so go through the history, find the calls that remain unanswered, and respond to each.